**Q: Someone told me that banning commentary makes Claude agents more accurate. True?**

That overstates one result. In the Claude Cookbook's latency eval (November 2, 2026), Opus 5.5 at medium effort went from 98.4% to 99.5% correct, reported as a significant gain of 1.2 points, after this was added to the system prompt:

```
Write no text outside your tool calls: no plans, notes, summaries or explanations. Nobody reads that text, and the customer waits while you write it. Fill in the recorder call's arguments exactly as the manual asks.
```

Look at the last sentence. It tells the agent to fill in the recorder tool's arguments exactly, and the gain may have come from that sentence rather than from cutting commentary. The result therefore doesn't show that silence itself improves accuracy.